Dmitri runs Claude Code in auto mode, the permission mode in which a classifier reviews Claude's actions. Midway through a session on a web scraper, he limits where Claude's shell commands can write and connect. His scripts call several sites, and he has started noting each hostname in a text file by hand.

What he just turned on is Bash sandboxing, and auto mode users have one extra step: restart Claude Code after turning sandboxing on. After the restart, Claude can list the websites and servers a command needs.

So Dmitri's order is to type `/sandbox`, pick a sandbox mode on the **Mode** tab, read the confirmation line, and then restart Claude Code before he continues working in auto mode.